"Block Lock File Edits" is a Claude Code PreToolUse hook recommended by the claude-automation-recommender skill of the claude-code-setup plugin. It blocks direct edits to lock files. The JavaScript lock files that trigger the recommendation are `package-lock.json`, `yarn.lock` and `pnpm-lock.yaml`; the others are `Cargo.lock`, `poetry.lock` and `Pipfile.lock`. The reason given is that lock files should only change via the package manager.